The exception report that a controller signs off lands in `./out/`, written by a tier that never opens an outsider file and has no connectors. Its tool set is `Read`, `Write` and `Edit`, which earns it the label Write-holder in the security table. In Anthropic's GL Reconciler managed-agent template, found in the GitHub repository anthropics/financial-services, this tier is named `resolver`.